# Troubleshooting: an MCP tool's array output does not fit the types

**Symptom.** A tool on a Model Context Protocol (MCP) server needs to return a list, such as hourly weather forecasts, but the TypeScript types in the project allow only an object. An output schema with `"type": "array"` does not fit them either.

**Likely cause.** The types follow the definitions that preceded proposal SEP-2106 (created 2026-01-06, now Final). Back then `structuredContent`, the structured data in a tool result, was declared as `{ [key: string]: unknown }`. An object with string keys cannot be a top-level array, and the workaround was a container such as `{ "forecasts": [ ... ] }`. The earlier `outputSchema`, the schema for a tool's output, insisted on `type: "object"` and allowed only `properties` and `required` beside it.

**Fix.** SEP-2106 defines the optional output schema without a fixed type:

```typescript
outputSchema?: {
  $schema?: string;
  [key: string]: unknown;
};
```

It also lets `structuredContent` be any JSON value that this schema validates, so the list can be returned directly.

**Why the wrapper was worth removing.** According to the proposal, the object-only rule put needless nesting into responses, ran against common REST API patterns, and made it impossible to validate an array response directly with a schema.

**Compatibility.** SEP-2106 loosens `inputSchema`, `outputSchema` and `structuredContent` so that servers can draw on JSON Schema 2020-12, and it does so while maintaining backward compatibility with existing implementations.

**If the mismatch persists.** The proposal is a historical record and omits protocol changes made after finalization, so check the current MCP specification and its changelog.